**A write request does not always land in the admin log**

The HTTP method does not determine where Claude Models on Google Cloud (Anthropic managed) activity is audited. Deleting a memory store, running a deployment or canceling a dream falls under the Data Access audit log type, along with usage reports and compliance reads. A plain `GET /v1/organizations/external_keys` goes elsewhere, even though it only reads. Every encryption key route, together with the Safety Case `respond` route, is recorded by Google Cloud in Admin Activity audit logs.